**Incident review (practice scenario): Claude API calls from AKS fail with no deployment to blame**

*Setting.* An Azure Kubernetes Service (AKS) pod uses Entra Workload Identity to obtain a Microsoft Entra token and trades it for an Anthropic access token through Workload Identity Federation. The federation issuer, Anthropic's record of the Entra tenant, came from the **Microsoft Entra** tile of the Claude Console's **Connect workload** wizard, so its `max_jwt_lifetime_seconds` was `7500`.

*Why it had worked.* Entra's `client_credentials` tokens run for 60 to 90 minutes by default, or 5,400 seconds at most, which fits under the wizard's ceiling.

*What broke.* An administrator applied a tenant token-lifetime policy. Exchanges started returning the opaque `401` `authentication_error` with the message `Authentication failed`. Continuous Access Evaluation (CAE) can lengthen tokens as well.

*The wrong fix.* The on-call engineer raised the federation rule's `token_lifetime_seconds` from `600`, and the failures continued. That field sets how long the returned Anthropic access token lasts, and the SDK refreshes that token. The cap on the incoming Entra token belongs to the issuer.

*Diagnosis.* The engineer decoded a fresh Entra token and subtracted `iat` from `exp`. The difference was 10,800 seconds, above 7,500.

*The right fix.* On the **Issuers** tab of the Workload identity page, `max_jwt_lifetime_seconds` was raised to match the measured lifetime.

*Follow-up discussion.* One reviewer proposed `86400`. That value is the one to use when the tenant also runs managed identity workloads, because it covers both paths. This tenant runs only AKS pods, and every increase extends the period in which a leaked Entra token can be exchanged, so the team kept the measured value.